Before each board meeting, Felix, the treasurer of a housing cooperative, asks Claude for text and then spends an evening pasting it into a word processor, rebuilding tables cell by cell and drawing charts himself.

Much of that copying is avoidable, because Claude can create and edit files. It generates Word docs, spreadsheets, presentations, and other file types, so Felix can ask for the report as a Word doc, the budget as a spreadsheet, and the meeting slides as a presentation. Claude also produces visual and interactive content, including charts, diagrams, and interactive web apps, so he can request a chart of maintenance spending as well.

One condition applies in a Claude Enterprise organization: administrators have controls for visual content generation features, so what members can use there depends on those settings.